Marisol writes grant applications on her own and chats with Claude most days. She wants a paid upgrade just for herself, while her brother, who manages a twelve-person design studio, wants Claude for his whole staff. They assumed the same subscription would suit both of them.

It doesn't. The Claude Pro plan is Anthropic's paid plan for the Claude chat experience, and it is meant for individual consumers, so it fits Marisol. She should first confirm that she lives in one of the supported locations, because Pro is currently available only in certain places. Her brother is part of an organization that wants to use Claude with a team, so the plans for him to look at are Team and Enterprise.